**I avoid `Ctrl+Enter` in Claude Code because it kills whatever Claude is running. Is that still true?**

Only in some cases. Before v2.1.281 the key always interrupted the turn. From v2.1.281 on, if Claude is running shell commands, subagents, or other work that can move to the background, `Ctrl+Enter` shifts that work to the background, where it continues, and Claude reads your queued messages within the same turn.

An interrupt still happens in two situations. One is when Claude is only writing a response or running something that can't be backgrounded; Claude Code stops the turn and sends your messages next. The other is when you queued a `!` shell command ahead of your messages.